A `server/discover` request in the Model Context Protocol (MCP), version `2026-07-28`, asks a server for its identity, capabilities and supported versions. It is a JSON-RPC 2.0 request whose `params` contain only the `_meta` object. That object holds the protocol version, the client's identity and the client's capabilities.

```json
{
  "jsonrpc": "2.0",
  "id": 1,
  "method": "server/discover",
  "params": {
    "_meta": {
      "io.modelcontextprotocol/protocolVersion": "2026-07-28",
      "io.modelcontextprotocol/clientInfo": {
        "name": "example-client",
        "version": "1.0.0"
      },
      "io.modelcontextprotocol/clientCapabilities": {
        "elicitation": {}
      }
    }
  }
}
```